`root-cause-capa` is a skill in the Claude for Manufacturing plugin that takes sensor, inspection, production and maintenance data and aligns it onto a single timeline around an event. The plugin's `time-config.md` file warns about what happens when the clocks behind that data are off: the skill produces a spurious correlation, presents it confidently, and closes an investigation on the wrong cause.